**What's the URL for skill versions on Google Cloud?**

*Our team reaches Claude through the Anthropic managed offering on Google Cloud. I know the path ends in `/v1/skills/{skill_id}/versions`, but what goes in front, and how do I authenticate?*

On Google Cloud (Anthropic managed), the List Skill Versions path sits behind a prefix naming your project, the `global` location and your workspace, followed by `/invoke`. Authentication uses an access token printed by gcloud:

```bash
curl https://claude.googleapis.com/v1/projects/$ANTHROPIC_GOOGLE_CLOUD_PROJECT/locations/global/workspaces/$ANTHROPIC_GOOGLE_CLOUD_WORKSPACE_ID/invoke/v1/skills/$SKILL_ID/versions \
    -H 'anthropic-version: 2026-10-21' \
    -H "Authorization: Bearer $(gcloud auth application-default print-access-token)"
```

In this request the workspace ID is part of the URL itself, and the bearer value is the output of `gcloud auth application-default print-access-token`.